**Plugin layout in claude-for-legal**

`.claude-plugin/marketplace.json` is the marketplace manifest of the `claude-for-legal` repository, with one entry per plugin. Each first-party plugin then has its own directory with a common set of files:

```
<plugin>/
  .claude-plugin/plugin.json      # name, version, description, author
  .mcp.json                       # MCP servers the plugin connects to
  CLAUDE.md                       # practice-profile template
  README.md                       # per-plugin docs
  skills/<name>/SKILL.md          # one skill per directory
  agents/<name>.md                # subagent definitions
  hooks/hooks.json                # hook config
```

In most plugins `hooks/hooks.json` is only an empty stub, and the plugin's `CLAUDE.md` serves as a template for a practice profile.